A general counsel entering a new country worries about the topics she would not think to raise with local lawyers. She wants a complete list before the first call.

The outside-counsel briefing request in the international-expansion skill of Anthropic's employment-legal plugin has 13 items:

1. Entity and engagement structure
2. Employment contract requirements
3. Termination
4. Mandatory benefits and employer contributions
5. Restrictive covenants
6. Employee representation
7. Data protection
8. Work authorization
9. Industry-specific rules
10. Contractor/independent-contractor risk
11. Equity / incentive compensation
12. Day 1 compliance
13. Top 2-3 things that surprise US companies hiring there for the first time

The last item speaks to her worry directly. It asks counsel what they wish clients had asked earlier, and what has changed recently that a US team might not have caught.